A size limit of `adata.n_obs * adata.n_vars < 1e8` decides whether an AnnData matrix is small enough to turn dense with `adata.X.toarray()` when scvi-tools raises a sparse matrix error. The troubleshooting guide of the scvi-tools skill in Anthropic's bio-research plugin blames such errors on an incompatible sparse format or an expected dense array. Its other option, listed first, is converting to the most compatible sparse format, CSR:

```python
from scipy.sparse import csr_matrix
adata.X = csr_matrix(adata.X)
```